Rafael's travel-booking server points to a logo hosted on his company's CDN. He set that web address up for other clients, but in Claude his booking view keeps showing the connector's icon.

The view is an MCP App, an interactive interface within a Claude conversation, and Claude doesn't fetch a declared app icon from a URL. The icon's `src` must be an inline `data:` URI, with the image encoded directly in the string. Rafael doesn't have to delete the hosted version: an `https:` entry for other clients can stay in the `icons` list, placed after the inline one. With the MCP TypeScript SDK, where `inlineIcon` holds the `data:image/png;base64,` source:

```ts
const server = new McpServer({
  name: "booking",
  version: "1.0.0",
  icons: [
    inlineIcon,
    { src: "https://cdn.example.com/icon.png", mimeType: "image/png" },
  ],
});
```

Even then, declared icons aren't available in every organization or conversation.